A pediatric nurse practitioner keeps hearing that clinicians are making their own software with AI, and she wants to see real examples and hear technical questions answered by the people who make the tool. Anthropic's webinar "Claude Code for Healthcare: How Physicians Build with AI" covers both interests, and it is available on demand. It shows tools that healthcare workers have built for patient care using Claude Code, so she can see what practitioners have made. It also includes an open Q&A with Anthropic's Claude Code team, devoted to technical questions about applying Claude Code in healthcare environments. Daisy Hollman of the Claude Code team at Anthropic is a featured speaker, alongside two physicians, Graham Walker, MD, and Michał Nedoszytko, MD, PhD.